`max_age` has no power to make a person sign in to Claude again when an app uses signing in with Claude, a Beta Service. The same holds for `prompt=login`. An app that sends either parameter in its authorization request shouldn't assume that a new Claude sign-in took place. What the app can do is read the `auth_time` claim, which reports when the person last signed in.